The security guidance plugin is the in-session security layer for Claude Code. It reviews code as Claude writes it and covers common vulnerabilities in that code, which are then fixed in the same session. It is a separate tool from the Claude Security plugin, which runs a deep multi-agent scan of a repository or diff on demand, and from Code Review, which reviews pull requests on Team and Enterprise plans.